**The `model` override in Amazon Bedrock sessions**

`model`, inside an `agent_with_overrides` object, replaces the agent's model for one Claude Managed Agents session on Amazon Bedrock (beta). It takes an inference profile ID, either as a string or as `id` in an object. The ID's prefix, such as `us.`, `eu.` or `global.`, decides where the model runs. A 400 error comes back for a Claude model name (`claude-sonnet-5-5`), an ID without a geography prefix (`anthropic.claude-sonnet-5-5`) or an inference profile ARN.

```json
"agent": {
  "type": "agent_with_overrides",
  "id": "<agent ID>",
  "model": "us.anthropic.claude-sonnet-5-5"
}
```